A cost analyst opens a plating vendor's reply and finds one price for a whole batch and no word about the quality terms. She is tempted to divide the price by the quantity and to treat the silence as agreement.

The supplier-bid contract in the claude-for-manufacturing plugin rules out both moves on the record. Its principle reads: "Every value is what the supplier stated, with where they stated it." A bid that quoted a lot price has no unit price on the supplier bid record. A bid that said nothing about the quality clauses has not accepted them.

For gaps, the contract follows the plugin's `absent-is-not-zero.md` rule. A field the supplier did not supply is null and is listed in `fields_missing`, the record's list of unsupplied mandated fields. It is never zero, never a default and never "probably included."